Reading Activity Feed events across a whole Claude Enterprise tenant takes two choices when you create a Compliance Access Key. The key has to cover the parent organization, so that it sees the parent's events together with those of every linked organization under it. It also has to carry the Compliance API scope that permits reading the feed, which is `read:compliance_activities`.